For Claude Sonnet 5.5 and Claude Haiku 5.5, per-message `effort` comes with a condition: thinking has to be on. The feature sets effort through `output_config` on a system message and is in beta under `mid-conversation-output-config-2026-07-01`. Each model has its own failing combination. Claude Sonnet 5.5 answers with a 400 when the request uses `between_tools`, and Claude Haiku 5.5 answers with a 400 when the request uses `disabled`.